**A startup check for a misconfigured model name**

Municipal parks departments self-host an irrigation scheduling service, and each one types a Claude model ID into a config file. The schedules rely on the model working out water budgets before it replies, so the developer wants the service to confirm at launch that the chosen model can do that.

The capability is thinking on the Claude API, the work Claude does ahead of its answer. These Claude 5.x models support it:

- Fable: `claude-fable-5-2`, `claude-fable-5-1`, `claude-fable-5`
- Mythos: `claude-mythos-5-2`, `claude-mythos-5-1`, `claude-mythos-5`
- Opus: `claude-opus-5-6`, `claude-opus-5-5`, `claude-opus-5`
- Sonnet: `claude-sonnet-5-6`, `claude-sonnet-5-5`, `claude-sonnet-5`
- Haiku: `claude-haiku-5-5`

`claude-mythos-preview` supports thinking too. Its ID has no version number, so a check that matches on "-5" would wrongly reject it, and comparing against exact IDs is safer. Several Claude 4.x models, such as `claude-opus-4-8`, also support thinking.